**Letting Claude query a database without being able to change it**

Priyanka, a data analyst at a furniture retailer, runs SQL in one window and pastes the result tables into Claude Code in another. She would rather have Claude run the queries itself, but she worries that a stray statement could overwrite order records.

DBHub fits this job. It is an MCP server, meaning a program that gives Claude Code access to an outside system through the Model Context Protocol, and it ships as the `@bytebase/dbhub` package. DBHub connects Claude to a relational database such as PostgreSQL through the connection string passed in its `--dsn` option.

Her safeguard is the account named in that string. With a read-only database user, the queries Claude runs can't modify data:

```bash
claude mcp add --transport stdio db -- npx -y @bytebase/dbhub \
  --dsn "postgresql://readonly:pass@prod.db.com:5432/analytics"
```

In this command, `readonly` is the read-only user.